In the summer of 2024, an operations director named Kwame was preparing a one-slide briefing for colleagues at a manufacturing firm. They had long equipment manuals, material that was not plain text and an in-house maintenance application, and they wanted to know what Claude offered a large business.

The evaluation set of the Claude Cookbook's Retrieval Augmented Generation guide (July 2, 2024), written in the Claude 3 era, named four key enterprise capabilities:

- A 200K token context window, the amount of content the model could take in at once, which mattered for the manuals.
- Tool use for integration with specialized applications, such as the maintenance software.
- Multimodal input, meaning more than one kind of input.
- Enterprise-grade security and data handling for sensitive information.

Kwame's slide could list these four points. They describe Claude as of July 2024 and should carry that date.